The founder of a small commercial printing shop has three complaints. New inquiries slip through, he does not know whom to pitch next, and one app he depends on has no built-in link to Claude. Partner statements in Anthropic's announcement of new Claude for Small Business integrations match each one.

With HubSpot, the statement says, "every new lead gets answered, followed up, and logged to the CRM," the customer record system. With Clay, its statement says the tool finds the prospects, scores them against the business's best customers, and tells the owner what to lead with. It adds: "The owner decides who hears from them." With Zapier, the statement says owners can connect the apps they already use, including ones without a native connector, and put those workflows to work. All three descriptions are the partners' claims.